**How a custom tool call splits a session into two turns**

One user message to a Claude Managed Agents session can yield two consecutive turn spans with a tool run between them. Suppose the model asks for a custom tool called `list_issues`. The OpenTelemetry trace shows the first turn ending, then `anthropic.custom_tool_use list_issues` as the Anthropic SDK's session tool runner executes the tool. Next, `sessions.events.send` delivers the result and starts another `anthropic.session.turn` span. The stop reason that closes the first turn in this hand-off is `requires_action`.